# Overriding users' saved approvals for plugin tools

Administrators of Claude Desktop on 3P have the final say over the lasting approvals that users grant to plugin MCP server tools by clicking **Allow for all tasks**. For a single tool, a permission of `"ask"` or `"blocked"` makes Claude disregard the user's approval. To remove the option from the prompt and have Claude ignore saved approvals generally, set `mcpPersistentAlwaysAllowEnabled` to `false`.